Mei, a cloud administrator at a retail company, is moving a prototype into the company's AWS account so that it reaches Claude from there. She copied over the `ANTHROPIC_API_KEY` value that worked on a developer's laptop, and she can't see why sign-in fails.

The key belongs to a different route. According to the evaluation data in the Claude Cookbook guide "Retrieval augmented generation" (July 2, 2024), accessing Claude models through Amazon Bedrock requires AWS credentials. `ANTHROPIC_API_KEY` authenticates with the standard Claude API and is not the authentication method for Bedrock.

Mei has two ways to supply what Bedrock needs: she can provide AWS credentials directly, or she can rely on AWS credential providers. Either one replaces the Anthropic key for the Bedrock version of the prototype.